An online furniture retailer runs its Claude-powered shopping assistant out of an AWS account, and the lead developer wants Anthropic to recognize that account as belonging to the company's Anthropic organization. She assumes one person can finish this from one screen.

On Claude Platform the job is called linking a cloud account, and it is split between two places. She works in Anthropic's Verification Portal at portal.anthropic.com, where she identifies the account. An admin of the cloud account then runs a short setup inside the cloud itself to grant verification access. The same pattern covers an AWS account, a Google Cloud project and an Azure subscription.

What comes out is a linked cloud account. The retailer cannot unlink it on its own, so undoing a link means going to its Anthropic account team or Anthropic support.